**Is there a separate Bedrock client class in Anthropic's Java SDK?**

*Someone who assumed yes:* I keep searching for a dedicated client type to reach Claude Opus 4.6 on a Bedrock global endpoint from Java.

**Answer:** You use `AnthropicOkHttpClient.builder()` and plug in a Bedrock backend. `BedrockBackend.fromEnv()`, from `com.anthropic.bedrock.backends`, relies on the default AWS credential provider chain. The `global.` model prefix requests global routing.

```java
import com.anthropic.bedrock.backends.BedrockBackend;
import com.anthropic.client.AnthropicClient;
import com.anthropic.client.okhttp.AnthropicOkHttpClient;
import com.anthropic.models.messages.MessageCreateParams;

void main() {
    AnthropicClient client = AnthropicOkHttpClient.builder()
        .backend(BedrockBackend.fromEnv())
        .build();

    var message = client
        .messages()
        .create(
            MessageCreateParams.builder()
                .model("global.anthropic.claude-opus-4-6-v1")
                .maxTokens(256)
                .addUserMessage("Hello, world")
                .build()
        );
}
```

Watch the dependency version. The latest SDK defaults to API version `2026-10-21`, which Amazon Bedrock doesn't support for models numbered 4.6 or lower, so requests can return a 400 error. Pin your SDK version so a later install doesn't upgrade it.